**Q: Challenge header lists one set of scopes, server metadata lists another. Which wins for this request?**

The challenge wins. According to the Model Context Protocol (MCP) authorization specification (version 2026-07-28, HTTP-based transports), an MCP client MUST treat the scopes given in the server's `WWW-Authenticate` challenge as authoritative for the current operation. They are the scopes required to satisfy the request that was just made. If the header carries `scope="files:read"`, the client needs `files:read` for that request, whatever the `scopes_supported` field of the Protected Resource Metadata document contains. When re-authorizing, the client SHOULD also include any previously granted scopes, so that other operations keep the permissions they need.